**Q: How do I display people as they come into my Zoom Video SDK session on Windows?**

Use the Canvas API, which the Zoom plugin's `video-sdk/windows` skill recommends for remote participants; the SDK renders their video directly into your window. The `onUserJoin` callback receives the new users as an `IVideoSDKVector<IZoomVideoSDKUser*>`. Loop over it with `GetCount()` and `GetItem(i)`, and call `subscribeWithView` on the canvas from each user's `GetVideoCanvas()`:

```cpp
void onUserJoin(IZoomVideoSDKUserHelper*, IVideoSDKVector<IZoomVideoSDKUser*>* userList) {
    for (int i = 0; i < userList->GetCount(); i++) {
        IZoomVideoSDKUser* user = userList->GetItem(i);
        IZoomVideoSDKCanvas* canvas = user->GetVideoCanvas();
        canvas->subscribeWithView(userVideoHwnd, aspect, resolution);
    }
}
```

The skill's fuller pattern adds a check in this loop that skips your own user, obtained from `sdk->getSessionInfo()->getMyself()`, so that only remote users are subscribed here.